MCP tunnels is a Claude Platform feature for connecting to MCP servers that live inside your private network. It became available on May 19, 2026, as a research preview. MCP tunnels is the feature to consider when the MCP server you want to use runs on your own private network.